**Pasting a full command when adding an MCP server in VS Code**

*I have a one-line launch command for an MCP server. Do I need to break it apart by hand for the Claude Code extension's dialog?*

Not if it's a plain command line. Claude Code 2.1.336 (December 3, 2026) improved the MCP (Model Context Protocol) dialogs in the VS Code extension so that a plain command line pasted into the Command field gets split for you.

Two other changes to those dialogs came in the same release. Signing in to a claude.ai connector began saying how the sign-in ends. And a server's page started showing that server's scope and its address, though this last item applied only to the extension's new look.